`&body`, the first argument of `verify` on `client.beta().webhooks()` in the Claude Rust SDK, expects the raw request body of a Claude Managed Agents (beta) webhook delivery. Supply the body as it came in with the HTTP request, not a value that your code has already parsed out of it. The method checks the signature and timestamp and does the parsing itself, returning the event.

```rust
// body must be the raw request body
let event = client.beta().webhooks().verify(&body, &headers)?;
```